**Is there a current backup? The first question after losing `data/`**

When everything in `data/` disappears from a Docker Compose host running a Claude Enterprise MCP tunnel, find out first if your backup is current. A "no" sends you to the rebuild procedure. A "yes" leads to three steps: bring the directory back under its original owner and mode, refresh the server certificate, which may have expired, and recreate both containers. Those three steps make up the procedure named "Restore a backup".